Claude can expand the valuation methodology in an investment memo by adding the detailed calculations and assumptions that support the price target. A user can ask for the DCF (discounted cash flow) math step by step, covering revenue assumptions, margin projections, discount rate and terminal value. Claude can also build a sensitivity table, which shows how the target price changes when growth rates or margins differ from the base case. The memo workflow uses capabilities available to Claude Enterprise customers.